Told to change how an old order system calculates discounts, a developer searches for a design document and finds nothing. The person who wrote the module left long ago, and the one colleague who partly understands it will not promise that an edit is safe.

Anthropic's Code Modernization Playbook describes how legacy systems reach this state. It says documentation is often lost over time through staff turnover and organizational changes. The original designers and implementers have often moved on as well, taking with them the contextual knowledge that made the systems comprehensible. What remains, according to the guide, is critical business logic trapped in code "that few understand and even fewer can modify safely." The playbook presents this loss as part of legacy engineering practices, which it calls the root cause of the trends blocking digital transformation.